A data engineer named Tomasz is reading a colleague's Claude Code extension and keeps meeting functions written as `async ($, e, next) =>`. He wonders whether each kind of event has its own signature to memorize.

It doesn't. The code is a Claude Code mod, a plugin with JavaScript or TypeScript event handlers called hooks (v2.1.287 or later), and Claude Code passes every hook the same three arguments:

* `$` is the mods API. It holds every method a mod can call to reach outside itself, grouped in namespaces such as `$.ui` and `$.command`.
* `e` is the event's input as plain data, for example a tool call's name and arguments.
* `next` is the next handler, which passes the event along and returns the result.

This hook uses all three:

```javascript
on('tool.call', async ($, e, next) => {
  $.ui.invalidate('ui.render')
  return next(e)
})
```